Phase 4 of the `earnings-preview-single` skill is titled "News, Estimates & Sector Intelligence (via Kensho Grounding)". The skill belongs to the partner-built S&P Global plugin in Anthropic's anthropics/financial-services GitHub repository, and it generates an equity research earnings preview for one company. In this phase Claude is told to run five queries with `search`, the tool of the Kensho Grounding MCP server. They cover earnings estimates, analyst ratings, risks, recent news and the sector outlook. The instruction is to run every one of them: "Do NOT skip any."